A docs repository, a config repository or a prototype may see the wrong findings marked 🔴 Important, because the default calibration of Claude Code's Code Review targets production code. Such repositories might want a far narrower definition. The remedy is to spell out in `REVIEW.md` which kinds of finding deserve Important and which are at most a Nit. Severity can also be raised, for instance by making every `CLAUDE.md` violation Important. Note that certain instructions require the root `REVIEW.md` on a protected default branch.